**What rule is behind "only when the call's tool is a custom tool that the request defines"? And how do I tell which call it means?**

The rule concerns async tools on the Messages API: any call with a running result, one with `status: "running"`, needs its tool defined as a custom tool for as long as that result stays in `messages`. A request that breaks the rule gets a 400 `invalid_request_error`.

The path at the start of the message locates the call's running result. For example, `messages.2.content.0` is the first block of the third message. That result may be far back in the history, and the error can appear even when your request sends no new result. Look up the call at that path and check whether its tool is a custom tool that the request still defines.